# Recipe: turn a delivery message into a JSON log line with the Claude Java SDK

**Goal.** Have Claude read a free-text message, obtain a Java object, and print that object as one line of JSON. The recipe uses JSON outputs, the part of structured outputs that makes Claude's response follow a schema. Imports are omitted.

```java
static class Delivery {
    public String courier;
    public String city;
    public boolean delayed;
}

void main() throws Exception {
    AnthropicClient client = AnthropicOkHttpClient.fromEnv();

    StructuredMessageCreateParams<Delivery> params = MessageCreateParams.builder()
        .model(Model.CLAUDE_OPUS_5_6)
        .maxTokens(1024)
        .addUserMessage("Extract the details: Marek is running late with the parcel for Lyon.")
        .outputConfig(Delivery.class)
        .build();

    StructuredMessage<Delivery> response = client.messages().create(params);
    Delivery delivery = response.content().stream()
        .flatMap(block -> block.text().stream())
        .findFirst().orElseThrow().text();
    IO.println(new ObjectMapper().writeValueAsString(delivery));
}
```

1. **Declare the class in a supported place.** `Delivery` is nested, so it is `static`. A top-level class is the other recommended option.
2. **Hand the class to the builder.** With `.outputConfig(Delivery.class)` in the chain, the builder produces a `StructuredMessageCreateParams<Delivery>`, and the SDK derives a JSON schema from the class.
3. **Expect local validation.** The SDK checks the derived schema on the client side and refuses any constraint that the API does not support.
4. **Read the typed value.** `create(params)` returns a `StructuredMessage<Delivery>`. The stream keeps the text blocks and takes the first one, and its `text()` call returns the parsed `Delivery`.
5. **Serialize it.** `ObjectMapper.writeValueAsString()` writes the object back out as JSON.

**Variation across languages.** Step 3 sets Java apart from four other helpers. TypeScript's `zodOutputFormat()`, the C# `Create<T>()` overload, Go's beta struct schema and PHP's `StructuredOutputModel` classes all have their schema transformed by the SDK, whereas Java leaves the schema untransformed and rejects what is unsupported.